Naming each output format is a prompting technique for repurposing content in Claude Cowork. Listing "blog post, LinkedIn thread, three social posts" tells the skill which channels to write for. One insight from a webinar can then become, for example, a 1,000-word article with H2s (second-level headings) for the blog and a seven-part, hook-first sequence for the thread.